An IT administrator at an architecture firm removed several of Claude's tools for the whole organization. Most of them are gone from developers' terminal sessions, yet one developer reports that a web tool still works on his laptop. The field involved is **Disabled built-in tools**, on the **Capabilities** page under **Organization settings > Desktop 3P** in the Enterprise Admin Console. Claude Code in the terminal follows it, so Claude can't use the tools listed there. The exception depends on the version: Claude Code 2.1.358 and earlier don't remove a web tool that the administrator set to **Code only**. The administrator should check whether that web tool is set to **Code only** and whether the laptop runs 2.1.358 or earlier. If both are true, the tool's presence is expected for that version.